An employment lawyer is bringing a claim under a little-used state statute. He doubts that any standard checklist covers it and asks how a chart would know what must be proved.

Step 2 of the civil mode in the `/claim-chart` skill (litigation-legal plugin, Anthropic's claude-for-legal repository) loads elements by three paths. The first is the template library, `references/element-templates.md` in the skill's directory, which holds baseline elements for common causes of action and defenses. The second is custom: the user defines the elements, or pastes a jury instruction, a statute or a count from the complaint, which Claude is told to parse into numbered elements. The third covers affirmative defenses. Pasting his statute uses the custom path. Even when a template fits, it is only a baseline, because elements and pattern-instruction language vary by jurisdiction and the controlling pattern instruction or statute controls.